The base URL `https://api.anthropic.com/v1/organizations/` prefixes all endpoints of the Claude Admin API, for example:

```
GET https://api.anthropic.com/v1/organizations/users
GET https://api.anthropic.com/v1/organizations/rbac_groups
```

Sharing a prefix does not mean sharing access. Claude Console (Claude Platform) and Claude Enterprise (claude.ai) organizations each reach their own subset of the endpoints and authenticate with different Admin API keys. The first request above is available to both types, while the second works only for Claude Enterprise.